**Drop count: meaningful only after replay**

The drop count in a Claude API preserved-thinking test is the number of `thinking` blocks discarded. It carries information only if thinking was sent back for checking. Three kinds of sample send none or little: the first request of a conversation replays nothing, short turns may return no thinking block, and a harness that strips thinking leaves nothing to check. Read the replayed-thinking count before the drop count on every run.